# Questions and answers: data, Outputs and legal use in the Claude Help Center

Each answer below names an article in "Privacy and legal", a collection of the Claude Help Center at support.claude.com.

**I run a website. Where do I find out about Anthropic's crawler?**
Read "Does Anthropic crawl data from the web, and how can site owners block the crawler?". It addresses whether the crawling happens and how a site owner blocks it.

**Where is the question of training a model on Outputs addressed?**
The article "Can I use my Outputs to train an AI model?" is devoted to it.

**How does Anthropic treat requests from governments for user information?**
Anthropic has a policy for such requests, and it is the subject of "What is Anthropic’s policy for handling governmental requests for user information?".

**Does Anthropic have a Data Processing Addendum?**
Yes. The addendum, known as the DPA, can be viewed and signed, and "How do I view and sign your Data Processing Addendum (DPA)?" explains how.

**Is there guidance on using Claude for legal work?**
There is one article on it, titled "Using Claude for Legal Work: Privilege, Confidentiality, and How to Think About Configuration". The three topics in its subtitle describe its scope.

**I received an error saying "Output blocked by content filtering policy". Is that covered here too?**
It is. Users of Anthropic's products can encounter this error, and the collection explains why it occurs.